**Must the chat input stay locked until background tools finish?**

*I assumed users can't send anything once Claude has ended its turn with an async call pending, so I disable the text box.*

You can leave it enabled. With async tools on the Claude Messages API, a call answered with `status: "running"` stays open across messages. When the user writes while you wait after Claude's `end_turn`, check whether a result is ready:

- **No result is ready.** Send the user's message as usual, and the call stays running.
- **A result is ready.** Put its `tool_result` block before the user's text in the same message.

Claude Haiku 5.5 is the exception to the second case. On that model, send the ready result in a request of its own, and send the user's text after Claude's response.